Current Claude models, the latest large language models from Anthropic, excel in six areas: reasoning, coding, multilingual tasks, long-context handling, honesty, and image processing. The latest lineup on Claude Platform consists of Claude Fable 5.2, Claude Opus 5.6, Claude Sonnet 5.6 and Claude Haiku 5.5. Each of these four models has a context window of 1M tokens, accepts both text and image input, and produces text output.